**Nervous about this one. After my app summarizes the early part of a chat, I'm supposed to strip thinking from the turns I keep. Won't Claude lose those turns altogether?**

No, only the thinking goes. Claude models with preserved thinking still read a kept turn without its thinking, so the turn stays part of the conversation.

The stripping is needed because your summary replaced the messages that the thinking originally followed, which makes that thinking fail the Claude API's prefix check. You can remove the thinking yourself or send `"drop_block"`, an option that requires the `thinking-binding-controls-2026-08-01` beta in the `anthropic-beta` header. Either route leaves the turn readable to Claude. The same applies when your code cuts older turns without summarizing them.